Personal knowledge synthesis is one of the research and analysis uses of Claude Cowork, the feature on paid Claude plans that executes multi-step tasks for you. Claude analyzes your notes, journals, or research files and surfaces patterns, themes, and connections you might have missed. File access in Cowork is controlled, so Claude reads and writes only in the folders you have connected to it.